The feature-risk-assessment skill in Anthropic's `product-legal` plugin lists five conditions for running it. The launch review may have found a novel pattern missing from the calibration table, which is the plugin's record of what the company blocks and what it waves through. The review may have found something in the "usually blocks" category. The general counsel (GC) or leadership may have asked "what's the risk here" and want more than a one-liner. The feature may sit in an area of active regulatory attention (AI, children, biometric, health). Someone outside legal may be worried, and a structured answer would help. With none of these present, the launch review is enough.